**My new Claude Tag Bundle credential came back with `"path_prefixes": []`. Empty means nothing is reachable yet, correct?**

It's the reverse. When you create a credential without sending path prefixes, it covers every path on the hosts in `allowed_hosts`, and the response shows that as an empty list. Claude can also use the credential with every HTTP method. Send path prefixes if you want it to cover less.

Think about who can trigger it, too. Anyone who can work with Claude in a Slack channel or workspace where the Bundle is attached can have Claude use the credential. Store a secret that grants only the access Claude needs at the service. This applies to the Claude Tag API beta, which is available to Claude Enterprise organizations only.